**Feeding settings to a local tool server from a program**

Priya administers a third-party (3P) deployment of Claude Desktop. One of her managed tool servers needs environment variables that her team's small executable already produces, and she had been wrapping the server's launch command in a script to pass them along.

Claude Desktop v1.21459.0 (2026-07-14) added two subfields to `managedMcpServers`, the key that holds administrator-managed MCP (Model Context Protocol) servers: `envHelper` and `envHelperTtlSec`. They let a managed stdio server, which is a local MCP server, load its environment variables from a helper executable that the administrator provides. Priya can supply her existing executable as the helper and use these subfields on that server's entry in `managedMcpServers`. The addition was made for 3P deployments and was described for stdio servers.